**We have a nightly Managed Agents job at 2 AM local time. I assumed the scheduler shifts it when daylight saving kicks in. Is that right?**

It doesn't shift it. A scheduled deployment in Claude Managed Agents (beta) starts sessions by matching its cron expression against the literal local clock, and that has two consequences on changeover days. On a spring-forward day, a time that never appears on the clock, such as 2 AM, is not triggered, so that run is missed. On a fall-back day, a time that appears twice fires twice, so you get a duplicate.

When either a missed or a duplicate execution is unacceptable, you have two fixes: move the schedule outside the 1–3 AM local window, or run it in UTC.